# Case study: what a Claude support bot may say about money and the future

Suppose an insurer's support handbook tells human agents three things: don't commit the company beyond your authority, don't discuss roadmaps, and don't talk about rivals. A developer building a chatbot on the Claude API can carry such rules into the prompt. Anthropic names brand guardrails and support policies as places from which the dos and don'ts for Claude's treatment of customers might be drawn.

Anthropic's Acme Insurance example (Python, Claude Opus 5.6) covers those three concerns in the last three items of a string called `ADDITIONAL_GUARDRAILS`:

```python
ADDITIONAL_GUARDRAILS = """Please adhere to the following guardrails:
1. Only provide information about insurance types listed in our offerings.
2. If asked about an insurance type we don't offer, politely state
that we don't provide that service.
3. Do not speculate about future product offerings or company plans.
4. Don't make promises or enter into agreements it's not authorized to make.
You only provide information and guidance.
5. Do not mention any competitor's products or services.
"""
```

Item 4 bounds the bot's authority. Its role is information and guidance, and unauthorized promises or agreements are out. Item 3 rules out guessing at what Acme will launch or do next, and item 5 keeps other companies' products and services out of the replies.

Quotes remain part of the job, and the prompt shows how to handle them. In the fifth sample conversation of the `EXAMPLES` string, a customer asks for a car insurance quote. The model reply names no figure. It requests the vehicle's make and model, the year of manufacture, the approximate miles driven and the primary driver's age, as four numbered questions, and explains that the quoting tool will generate the quote once the customer has answered.